**Questions and Answers: What `/written-consent` Discloses About Its Own Draft**

The `/written-consent` skill in the corporate-legal plugin of Anthropic's claude-for-legal repository drafts unanimous written consents for boards and committees. Several of its instructions concern telling the user what a draft does and does not rest on.

*How would I know whether the draft was matched to a prior consent?*
If no consents repository is connected, Claude is instructed to say so. It then takes the format from the seed consents (sample documents showing house style) in `~/.claude/plugins/config/claude-for-legal/corporate-legal/CLAUDE.md`. The user is told that the result follows house format but has no substantive precedent match, and is advised to look for an earlier consent of the same action type as a substantive starting point.

*What backs up a statement about state consent law?*
A citation. The skill calls for the controlling statute section, plus any charter or bylaw provisions that were relied on.

*Could the cited rule be out of date?*
The skill notes that state corporate codes are amended regularly, and for that reason it tells Claude to verify currency.

*What happens when a rule cannot be confirmed?*
The instruction is to "Flag uncertainty for attorney verification rather than stating a rule you haven't confirmed."

*Our legal team has already taken a position on one of these points. Is it used?*
Yes, provided the position is recorded in the plugin's CLAUDE.md. Claude is to apply it and also note the legal backstop being relied on.

*Where do these findings appear?*
They go in a short block titled "State-law notice", added to the output, which sums up the points that were confirmed and those that were flagged.